Whether a law school clinic takes on a new client's case is a question for two people: the law student, who analyzes the case, and the supervising professor, who makes the decision. Anthropic's claude-for-legal legal-clinic plugin keeps that choice with them. Its client-intake skill, run as `/legal-clinic:client-intake`, has Claude speed up gathering and structuring the client's information, and it lists deciding case acceptance among the things it does not do.